Claude 3D Builds, the artifact type for designing physical objects with Claude, is offered in beta on three plans: Pro, Max, and Ultra. It works best on the web or in Claude Desktop. Claude for iOS and Claude for Android also run it. On iPhone, iPad, and Safari there is a version requirement: iOS or Safari 26.2 or later.